# Normalizing financial data in the datapack-builder skill

The datapack-builder skill belongs to the investment-banking plugin in Anthropic's financial-services GitHub repository. It guides Claude in turning deal documents and filings into a data pack, an Excel workbook ready for investment committee review. After document extraction in Phase 1, the workflow runs through Phase 2 (Data Normalization and Standardization), Phase 3 (Build Excel Workbook) and Phase 4 (Scenario Building), the last of which applies only if projections are included.

Phase 2 opens with accounting presentation. Line items must carry the same names in every year, and revenue recognition treatment is standardized. Claude is told to identify and document one-time charges, to note any changes in accounting policy, and to create an "Adjusted EBITDA" reconciliation if one is needed. EBITDA is earnings before interest, taxes, depreciation and amortization.

Six common adjustments are listed, each with its own treatment:

- Restructuring charges are added back if they are truly non-recurring.
- Stock-based compensation is added back per industry standard.
- Acquisition-related costs are added back, with the amounts specified.
- Legal settlements or litigation costs are evaluated for the risk that they recur.
- Asset sales or impairments are excluded from operating results.
- Related party adjustments are normalized to market rates.

The phase closes with a data integrity check. Formulas confirm that subtotals sum correctly, the balance sheet is verified to balance, and cash flow is checked to tie to the changes in the balance sheet. Numbers are cross-checked across tabs for consistency, and any discrepancy is flagged for investigation.